Lead Maintainers hold final authority in the Model Context Protocol (MCP) project, a role commonly known as Benevolent Dictator for Life (BDFL). They can veto any decision made by Core Maintainers or Maintainers, they appoint and remove Core Maintainers, and they are administrators on all project infrastructure. Lead Maintainers belong to the Core Maintainer group and are expected to articulate their reasoning publicly.